No reinstall is needed when an Enterprise organization with Claude in Chrome already in use moves its users from the classic side panel to Claude Cowork sessions. The owner enables Cowork in the cloud, found under Organization settings > Cowork, and users of the browser extension then see the Cowork side panel automatically.